**Enterprise user here. An old Cowork task that ran on my computer opens, but I can only read it and can't continue. Why?**

Check whether the **Cowork** setting was turned off. On Claude Enterprise plans, tasks that ran on your computer need the **Cowork** setting on in two places: for your role and for your organization. If your admin turns **Cowork** off for either one, those tasks open read-only.

Having it on for the organization isn't enough if your role has it off, and the reverse is also true. Ask your admin to look at both settings. This condition is an exception to the usual behavior in unified Claude (chat and Cowork in one conversation), where earlier Cowork tasks open as they did before and can be continued.